An agency builds booking chatbots for hair salons, and every salon has a separate workspace. To keep the code tidy, one shared worker handles all retries after a refusal, using the agency's own credentials. None of those retries earns the caching discount.

Fallback credit (beta, `fallback-credit-2026-07-01`) lets a refused request move to another model without a second charge for caching the conversation, but its token belongs to the organization and workspace that received the refusal. This holds on the Claude API and equally on Microsoft Foundry. A token presented elsewhere yields a 400 error or a `reason` in `usage.fallback_credit`: `wrong_organization`, `wrong_workspace`, or `wrong_platform`, each meaning the token was issued somewhere else. The worker should store which salon's workspace produced each refusal and send the retry from there, within the token's 5 minutes.